The day before his setup session, an IP specialist wants to gather the right paperwork so he isn't searching folders mid-conversation. He is about to run `/ip-legal:cold-start-interview`, the cold-start-interview skill in the ip-legal plugin of Anthropic's anthropics/claude-for-legal repository. The skill tells Claude to ask for five kinds of practice documents: the portfolio list (or an export from the IP management system), brand guidelines, cease-and-desist (C&D) templates, the enforcement playbook, and the open source (OSS) policy. He can hand them over in three forms: file paths, Google Drive links, or IP-management record IDs. Claude asks for them because the skill then has it read the documents and extract the practice's actual positions for the practice profile, the document that every other skill in the plugin reads first.